A question mark remains in the rollout spreadsheet of a music-venue booking assistant. The team is preparing an AWS account so qualifying venues' Claude requests aren't retained, and one model never appeared in the pre-change lookup. The row says "unknown".

That lookup is the allowed-modes check in zero data retention (ZDR) setup on Amazon Bedrock. It runs only on `bedrock-mantle`, so it might not find a model offered only on `bedrock-runtime`. Such models are settled with a real call.

With the account's retention mode now at `none`, Amazon Bedrock blocks any model that would store requests or responses. Send a test request to every model the check didn't find. When Amazon Bedrock answers, the account can use that model with ZDR, and the row can be marked usable. If a `ValidationException` about the retention mode comes back, restore the earlier mode and contact the Anthropic account team.